Keeping the prompt cache while turning effort up or down partway through a conversation is possible on Claude Opus 5.5 and Claude Fable 5.1, and on Claude Opus 5 where the platform supports it. A coding session, for instance, might spend more tokens on a difficult step and fewer on the routine follow-ups. With Claude Opus 5, thinking must not be disabled, or the change draws a 400 error. The Messages API feature that does this is the per-message `output_config`, which carries the new effort level.